A filter of 100 domains, or a fetch filter entry like `example.com/blog`, has to be reworked before a Messages API web tool setup runs on Claude Managed Agents. There, each `allowed_domains` or `blocked_domains` list stops at 64 entries, and `web_fetch` takes hostnames without paths. Some fields from the Messages API web search and web fetch server tools also have to be dropped during the port, because the Managed Agents `web_search` and `web_fetch` tools do not offer them: `cache_control`, `citations` and `max_uses`.